**Choosing the Docker Compose setup command by whether you hold a token**

Once the stored domain is gone from the first Docker Compose host of a Claude Enterprise MCP tunnel with a setup-issued server certificate, setup has to run at once. If an Owner gave you a setup token for the correct tunnel, use the form that prompts for it, in the deployment directory:

```bash
(
  printf 'Setup token: '; read -rs API_TOKEN; echo
  export API_TOKEN
  docker compose run --rm -T -e API_TOKEN setup </dev/null
)
```

Lacking that token, run nothing but `docker compose run --rm -T setup`. This domain or ID correction isn't available to research preview tunnels before release 3.0.0.